To pick a model, the team behind a wedding-planning app wants to run the same vendor-quote extraction across newer Claude families and compare results. Every run must return the same fields, so they first need to know which candidates accept a reply schema.

Structured outputs, which hold Claude's response to a schema, are supported on these models:

- **Opus:** `claude-opus-5-6`, `claude-opus-5-5`, `claude-opus-5`
- **Sonnet:** `claude-sonnet-5-6`, `claude-sonnet-5-5`, `claude-sonnet-5`
- **Haiku:** `claude-haiku-5-5`
- **Fable:** `claude-fable-5-2`, `claude-fable-5-1`, `claude-fable-5`
- **Mythos:** `claude-mythos-5-2`, `claude-mythos-5-1`, `claude-mythos-5`, `claude-mythos-preview`

Several Claude 4-series models are supported as well. With JSON outputs, the schema is sent in `output_config.format` with `type: "json_schema"`, and the JSON returns in the text content block. The comparison should allow for one split in the lineup: Claude 5.5 and earlier models have separate structured outputs guidance, which the team should read before testing those candidates.